**I'm calling a Zoom Meeting SDK method from Blueprint in Unreal and it isn't there, or the node looks different from what I expected. Where do I start?**

The Zoom plugin's "Unreal Common Issues" guide, in Anthropic's knowledge-work-plugins repository, calls this a wrapper method mismatch and gives two checks. First, find out whether the method is available in the C++ wrapper, the Blueprint wrapper, or both; these are the two wrappers through which an Unreal project calls the Zoom Meeting SDK. Second, validate the signatures of Blueprint nodes that may have been renamed or modified. A node can differ in name or signature from what you were expecting, so compare your call with the node's actual signature.